Tomás, who writes internal tools for a game studio, has three Claude agents passing notes through loose global variables. He can no longer tell who has unread notes or which agent is still running.

The Claude Cookbook's async multi-agent orchestration recipe (Python SDK with asyncio) gathers this state into one shared `Hub` class. Each agent gets an inbox list, an `asyncio.Event` for blocking waits, and a status entry:

```python
class Hub:
    def __init__(self):
        self.inbox: dict[str, list[dict]] = defaultdict(list)
        self.event: dict[str, asyncio.Event] = defaultdict(asyncio.Event)
        self.status: dict[str, str] = {}
        self._ids = itertools.count(1)

    def register(self, name: str):
        self.status[name] = "active"
        _ = self.inbox[name], self.event[name]

    def new_name(self, prefix="helper") -> str:
        n = f"{prefix}{next(self._ids)}"
        self.register(n)
        return n
```

Tomás calls `register(name)` for agents whose names he chooses himself, which marks them "active". When he does not want to pick a name, `new_name()` generates a numbered one such as `helper1` and registers it in the same step.